**Eval setup versus the shipped app**

*Asked:* Our support bot on the Claude API has changed a fair bit since we built its eval. What should I compare to be sure that the eval still tests the thing customers use?

*Answered:* Diff five items between the eval and what actually ships: the system prompt, the tool definitions, the model version, the sampling parameters, and the scaffolding (the code wrapped around the model call). The eval's config should match production on each.

Then check how the runner invokes the model. It must go through the app's real entry point. A copy of the call re-implemented inside the eval silently measures a different setup, so its scores describe something other than your bot.